**We use the Claude API with our data kept in customer-owned storage. Will Access Transparency events show up for that data?**

No. On Claude Platform (the Claude API), Access Transparency has no record for data held in customer-owned storage. It is one of the feature's explicit exclusions, so don't expect `anthropic_access` activities in your Compliance API Activity Feed for that data.

For context, Access Transparency is the capability that logs each human view of your retained covered content by an Anthropic employee. Covered content is prompt and response content sent through the Claude Messages API or Claude Code sessions, but the exclusions apply on top of that definition, and customer-owned storage on the Claude API is among them.